**I'm writing error handling for message threads. Does every 400 come with an `error_code` I can switch on?**

It doesn't, so add a default branch. In the message threads beta (Messages API, header `message-threads-2026-08-12`), certain requests with `thread` fail with a 400 that has no `error_code`. Two examples are a continue request missing `previous_message_id`, and a continue request that includes `system` or `tools`, which the thread already keeps from the create request.

Among the coded errors, `thread_unsupported_request` tells you that the request relies on a feature, or your organization has a setting, that threads can't handle. Resolve it by taking that feature out of the request, or by sending the full conversation as a request without the `thread` parameter.